An IT administrator at a school district has a spending report open and needs to tie a personal cap to the staff member it covers. With the Anthropic Terraform provider, currently in public beta, she reads limits through the `anthropic_beta_effective_spend_limits` data source, whose `items` list holds the report's rows. Each row has two read-only blocks, `scope` and `source`, and both include a `user` variant. That variant holds a single read-only string, `user_id`, which is the tagged ID of the member the spend limit applies to. The two paths in the schema are:

```
items.scope.user.user_id
items.source.user.user_id
```

Neither `user` variant contains a name or email address. For those she turns to the row's `actor.user_actor` block, which lists `name`, `email_address`, `deleted` and its own `user_id`.